Recall limits for Agent Skills arise because each Skill's metadata, its name and description, competes for attention in the system prompt. Recall accuracy here refers to how reliably the relevant Skill gets selected. With too many Skills active, Claude might fail to pick the right one or miss relevant ones entirely. The general guideline is to limit how many Skills are loaded at once: measure recall accuracy with the evaluation suite while adding Skills, and stop adding when performance degrades.